**One role, three job labels**

A marina operator's developer groups AWS log entries by role name to see what Anthropic does in the bucket behind a Claude-based berth-booking assistant. Writes, reads and deletions of review files all collapse into one group.

The grouping key should be the source identity. In a customer-held Amazon S3 bucket for Enterprise Frontier Safeguards (EFS) on Claude Platform, Anthropic names each session's job in that value, and CloudTrail records it. The review role accepts three:

- `anthropic-efs-review-cases`
- `anthropic-efs-review-responses`
- `anthropic-efs-review-removal`

Only the last one can delete, and its S3 actions are limited to listing versions and permanently deleting review cases, summaries and notices. The first two cannot delete. Their names do not split the permissions: each holds all of the role's other grants, so either may write a case or read a response.